**Q: I figured a research agent built on the Claude Agent SDK only handles text from the web. Do I need a separate pipeline to interpret a chart before it searches?**

No separate pipeline is needed. In Python, setting `allowed_tools=["WebSearch", "Read"]` in `ClaudeAgentOptions` enables both web search and analysis of images or documents. The Claude Cookbook's research agent reads a PNG chart with the Read tool, then searches the web in a follow-up query to validate or contextualize what the chart showed.

```python
from claude_agent_sdk import ClaudeAgentOptions, ClaudeSDKClient

async with ClaudeSDKClient(
    options=ClaudeAgentOptions(
        allowed_tools=["WebSearch", "Read"],
        max_buffer_size=10 * 1024 * 1024,
    )
) as research_agent:
    await research_agent.query("Analyze the chart in research_agent/projects_claude.png")
    async for msg in research_agent.receive_response():
        print(msg)

    await research_agent.query("Based on the chart analysis, search for recent news or data that validates these findings.")
    async for msg in research_agent.receive_response():
        print(msg)
```

The larger `max_buffer_size` guards against overflow when handling the image.